Platform, add-on, recap, minority, carve-out: these five labels are the deal types available when Claude classifies an inbound private equity opportunity for a first screen. The type is noted alongside other extracted facts such as financials, asking price and seller motivation. The list comes from the deal-screening skill, which Anthropic includes in the private-equity vertical plugin of its GitHub repository anthropics/financial-services.